**Moving an effort-switching app to AWS, Google Cloud or Microsoft**

An application that changes effort between turns on the Claude API can find the same capability with cloud providers. On AWS it is available through Claude Platform on AWS, Amazon Bedrock and Amazon Bedrock (`bedrock-runtime`). Claude Models on Google Cloud has it in both the Google managed and Anthropic managed versions, and Microsoft Foundry has it as well. Check the model before migrating, since every platform supports select models only. The capability is per-message effort, and it is in beta everywhere it is offered.